The Salesforce in Claude plugin from Anthropic includes a setup skill that acts the first time a seller uses the plugin. This skill identifies the seller's tools and connectors. It then creates a Claude Artifact tailored to two things about that seller: their role and their book of business, meaning the accounts they handle.